`max_retries` is an argument of the Anthropic Python SDK client that sets how many times a failed request is retried. The SDK default is 2. An async tool loop, which calls the Messages API while a slow tool runs in the background, can raise the value to 10:

```python
import anthropic

client = anthropic.Anthropic(max_retries=10)
```

With up to 10 retries, a short API overload doesn't end the loop while a tool call is still running.